`ZOOM_CLIENT_ID` and `ZOOM_CLIENT_SECRET` are two `.env` keys defined in the OAuth environment variables reference of the Zoom plugin for Claude, a partner-built plugin in Anthropic's `knowledge-work-plugins` repository. `ZOOM_CLIENT_ID` holds the OAuth client identity, and `ZOOM_CLIENT_SECRET` holds the OAuth client secret. The reference marks both as required with a plain "Yes", and it gives the same location for each: Zoom Marketplace -> OAuth app -> App Credentials.